Web browsers appear on the runtime list of the Anthropic TypeScript SDK with a qualification: support is disabled by default. The stated reason is to avoid exposing your API credentials. Installing `@anthropic-ai/sdk`, the library for the Claude API, therefore does not produce a client that works in a browser out of the box, unlike runtimes such as Node.js 20 LTS or Bun 1.0.